**Decision guide: choosing a Zoom granular scope by the operation**

A Zoom granular OAuth scope is a permission string whose second part names an action. The granular-scopes reference in the Zoom plugin, part of Anthropic's knowledge-work-plugins repository, lists the exact string for each endpoint. The cases below start from what an app needs to do.

**If the app creates or adds something, look for `write`.** A new webinar branding name tag uses `webinar:write:branding_name_tag`. Adding phone numbers for a Zoom Phone account's customized outbound caller ID uses `phone:write:customized_number:admin` or its `:master` counterpart.

**If the app changes an existing webinar item, look for `update`.** Editing a name tag uses `webinar:update:branding_name_tag`, Update a webinar survey uses `webinar:update:survey`, and Update live stream status uses `webinar:update:livestream_status`.

**If the app removes something, look for `delete`.** The reference gives `webinar:delete:poll` for Delete a webinar poll, `webinar:delete:branding_name_tag` for a name tag, and `webinar:delete:branding_virtual_background` for a webinar's branding virtual backgrounds. Caller ID numbers are removed with `phone:delete:customized_number` plus a suffix.

**If the app only lists records, look for `read` with a `list_` resource.** An account's customized outbound caller ID numbers are listed with `phone:read:list_customized_number` plus a suffix.

**Then settle the ending.** Each webinar scope named in this guide exists in a base form, an `:admin` form and a `:master` form. The three caller ID scopes are listed only with `:admin` or `:master`.

```
webinar:update:survey
webinar:update:survey:admin
webinar:update:survey:master
phone:delete:customized_number:admin
phone:delete:customized_number:master
```